**Q: Installed the Claude Code plugin in WebStorm, but none of its features show up. What should I check?**

Four checks cover this case in JetBrains IDEs. First, make sure you are running Claude Code from the project root directory. Second, open the IDE settings and confirm that the Claude Code plugin is enabled. Third, restart the IDE completely. One restart may not be enough, and you may need to do it several times.

The fourth check applies if you use JetBrains Remote Development. There the plugin must be installed on the remote host, through **Settings → Plugin (Host)**, not on your local client machine.